Controlling how an agent uses the web in the Claude Managed Agents beta comes down to four kinds of decision. To switch `web_search` or `web_fetch` on or off, set `enabled`. To restrict the sites those tools may reach, use `allowed_domains` or `blocked_domains`. For localized search results, supply `user_location`. If fetched pages bring in too much content, cap it with `max_content_tokens`. Each of these settings is written in the same place, the `configs` entry of the agent toolset.